Five known actions fit into four numbers when security control attestation activities from the Anthropic Compliance API (`org_security_control_attestation_updated`) are mapped to the Entity Management class of Open Cybersecurity Schema Framework (OCSF) 1.6.0. Deactivate (`11`) stands for `lapsed`, Delete (`4`) for `cleared`, and Create (`1`) for `attested`. Update (`3`) covers two of them, `renewed` as well as `changed`. These numbers go in `activity_id`, and a query that must separate a renewal from a change reads `unmapped.action`.